**The `expired` result type**

`expired` is one of four result types in Claude's Message Batches API, which processes groups of Messages requests asynchronously. It is assigned to an individual request when the batch reached its 24-hour expiration before that request could be sent to the model. Anthropic does not bill these requests. In the Python SDK, such a result has `result.result.type` equal to `"expired"`, and `result.custom_id` tells which request it was.